A moving-company app estimates box counts from a room checklist, with Claude working out of sight. The next release lets customers upload room photos and refine the estimate by typing. The release manager has scheduled a review of the feature's status for the week after launch.

That review belongs before the release. An offering served with Enterprise Frontier Safeguards (EFS), or zero data retention (ZDR) on certain models, is classified as promptable (open-ended instructions and output) or non-promptable (one or both reliably limited). Classify it again before any of these changes:

- Adding a chat box, a custom instructions field, or an API
- Showing Claude's output where only your own data appeared
- Letting people edit or extend a result by prompting
- Accepting a new kind of content, such as links or file uploads

The release includes the last two, so the manager moves the classification ahead of launch.